# Comparison: `make show-config` and `make reset` in the Long-Horizon Coding Agent Demo

Anthropic published the Long-Horizon Coding Agent Demo under the Apache 2.0 license at `anthropics/riv2025-long-horizon-coding-agent-demo`. The repository was built for AWS re:Invent 2025 and has since been archived. Two of its make targets deal with different kinds of information: one displays configuration, the other destroys agent state.

## `make show-config` displays configuration

This target shows the current value of every variable. Out of the box, the project selector `PROJECT_NAME` is `canopy`, and `DEFAULT_MODEL`, which takes a Bedrock model ID, is `us.anthropic.claude-opus-4-6-v1`. The AWS CLI profile in `AWS_PROFILE` is `default`, and `AWS_REGION` is `us-east-1`. `GITHUB_REPO`, the target repository written as owner/repo, gets its value from `Makefile.local`.

## `make reset` destroys agent state

This target clears everything the agent has accumulated, across several services:

| Where | What `make reset` does |
|---|---|
| Git | Deletes `agent-runtime`, local and remote, removing all generated code |
| GitHub issues | Closes all open issues labeled `agent-building` |
| SSM | Clears `/claude-code/session-id`, `/claude-code/current-issue` and `/claude-code/infra/deploy-state` |
| S3 | Empties the screenshots and previews buckets |
| CloudFront | Invalidates caches to purge stale content |

## When each applies

`make show-config` answers the question of which project, model, profile, region and repository are in effect. `make reset` is for starting fresh, at the cost of the generated code on `agent-runtime`. Once a reset has run, creating a new GitHub issue and adding a reaction triggers the next build.